The progress test in `/math-proof:siege`, a skill of the math-proof plugin in anthropics/claude-plugins-official, applies from round ESC_ROUND on. The judge, a sub-agent that plans each round, asks whether the last two rounds advanced the chain, meaning the derivation of the goal from proved results plus one unproved "missing statement". Two outcomes fail the test. One is settling more of the objects while the hard part of the missing statement stays open, so that the statement only narrows. The other is an equivalent reformulation. Both are recorded under Standing results and nothing more.